# `Turned off <rule> for now, but couldn't delete it from the settings file`

This Claude Code message reports a partial result. The rule named in place of `<rule>` has been switched off for now, but Claude Code could not delete it, so its entry remains in the settings file. To finish the job, find the settings file that lists the rule and remove the rule from it yourself. The message and its fix apply across the Claude Code CLI, the Desktop app and cloud sessions.